During an architecture review for a warehouse inventory assistant, a platform engineer asks two questions before approving the design: who runs the machines that perform model inference, and can staff at the model's maker get into them? Everything else in the warehouse system is hosted on AWS, and the engineer wants an accurate diagram.

For Claude in Amazon Bedrock, the service that offers the Messages API on the `bedrock-mantle` endpoint, both answers are definite. The infrastructure is managed by AWS. It has zero operator access, meaning that Anthropic personnel cannot access the inference infrastructure. Because of this arrangement, developers can build sensitive applications wholly within the AWS security boundary.

On the diagram, the engineer can place Claude inference inside that boundary. The application calls `/anthropic/v1/messages` on `bedrock-mantle`, in the Messages API shape also used by the Claude API.